**Six files and no server**

Six files, applied with `ant apply`, are enough to describe an agent that runs on a timetable without any server for its owner to maintain. Between them they cover the agent itself, the sandbox it works in, the schedule, the memory, the cap on spending and the vault holding credentials. This is the arrangement used by Daily brief, Anthropic's weekday Slack and GitHub briefing quickstart, which runs as a scheduled deployment on Claude Managed Agents.